**The `evaluated_permission` field on Managed Agents tool-use events**

`evaluated_permission` is a field on tool-use events in Claude Managed Agents, a beta of the Claude API reached over raw HTTP with the header `anthropic-beta: managed-agents-2026-04-01`. When its value is `"ask"`, the tool call is paused. This applies to three event types: `agent.tool_use`, `agent.mcp_tool_use` and `agent.custom_tool_use`. The paused call waits until the client posts a `user.tool_confirmation` event for it to `https://api.anthropic.com/v1/sessions/$SESSION_ID/events`, with a result of `allow` or `deny`.